**Q: What is Linear, and why does it show up in the Claude Marketplace?**

Linear appears in the agents and products part of the Claude Marketplace, where it is labeled a "Product development system" and marked "Powered by Claude." The listing describes Linear as the product development system for engineering, product, and design teams to plan and build software together. Its tagline there is "The product development system for teams and agents." The connection to Claude runs through Linear Agent: the listing says that with Claude in Linear Agent, teams can build using context from their issues, projects, documents, and connected tools.